**Q: I assumed the Noteplan MCP server could only read my notes, not change them. Is that right?**

No. The listing for Noteplan in the Claude marketplace, which describes it as an MCP server for the NotePlan app on macOS, says it can "Read, create, and edit notes and tasks in NotePlan." Reading is therefore only one of three actions, and they apply to tasks as well as notes. The listing also claims the server can organize folders, spaces and tags, so it works on how your notes are arranged and not just on their text. Among the tools it lists are `noteplan_get_notes`, `noteplan_manage_note`, `noteplan_edit_content` and `noteplan_folders`.